**From a plain-language description to a Cloudinary delivery URL**

Turning a description written in everyday language into a Cloudinary delivery URL is something a user can ask Claude to do once the Cloudinary plugin is installed. The URL is constructed from what the user described, and it is also validated. The part of the plugin responsible for both steps is its transformations skill, which comes included with the Cloudinary plugin on the claude.com marketplace.